The invalid cursor message for local sessions in the Claude Platform Compliance API is shared by the local session list and the local session messages endpoint. Local sessions run on users' machines. Either endpoint returns it as a 400 `invalid_request_error` for any `page` value it cannot decode:

```text
The page parameter is not a valid cursor for this request.
```

Causes include a token truncated or altered after it was stored, and one issued by a different endpoint or under a different parent organization. The messages endpoint also returns it for a cursor belonging to another session or sort order.